# Zoom Scribe Symptom Reference

The partner-built Zoom plugin for Claude ships a preflight runbook for Zoom Scribe, the transcription service, that maps common symptoms to likely causes. Fast mode refers to transcription of one short file with an immediate JSON response, and batch mode to jobs over many files, long recordings or archives.

| Symptom | Cause or next step per the runbook |
|---|---|
| Health check looks configured, but every real call fails | Credentials may be placeholders such as `${ZOOM_API_KEY}` or `${ZOOM_API_SECRET}`; reject such values |
| Schema error from fast mode | The request body or config fields are wrong |
| `413 Request Entity Too Large` in fast mode before the app logs anything | A reverse proxy limit, not Scribe |
| Browser mic chunk 1 works, chunk 2 onward is empty | Recorder/container boundary issue; restart the recorder for each chunk |
| Batch jobs queue but never complete | Storage auth, URI or webhook issues |
| Some files have no transcript | Inspect `/jobs/{jobId}/files` before re-submitting the whole batch |

Two rows have related checks elsewhere in the runbook.

The empty-chunk symptom concerns how browser audio is cut up. Later chunks produced by `MediaRecorder.start(timeslice)` cannot be assumed to be transcribable on their own. Rotating the recorder per chunk makes each uploaded blob a standalone file.

Stalled batch jobs lead back to the storage and webhook checks. Batch input and output URIs must be valid, and S3 mode needs AWS or pre-signed access set correctly. If notifications are expected, the webhook URL has to be public HTTPS. The matching check for fast mode is that the file URL or upload path resolves.